**CMEK: Claude Science features that aren't available**

Customer-managed encryption keys (CMEK) rule out two features for an organization using Claude Science. The first is remote control, one of the ways to connect a server, lab machine, or cluster. The second is Auto-review. For compute beyond Anthropic's cloud, an Owner can instead let members run code on their own computers and over SSH, unless the key covers only some workspaces.